A parcel-tracking widget runs several lookups in a row. Its designer wants short status lines for the waiting customer and has no use for reasoning at any step.

Two thinking types in the Claude API leave reasoning out of a tool loop, the cycle of tool calls and returned results. With `"between_tools"`, Claude does no reasoning before the first call and none after a tool result, but progress updates come back with text. With `"disabled"`, no thinking appears at either point.

The widget matches `"between_tools"`, since it can display the text of those progress updates while lookups run. The name should not be read as a promise of reasoning between calls. A product that wants Claude to reason about a result needs adaptive thinking, which thinks after a tool result when the result calls for it.